**Five steps of `state` protection in the Zoom plugin**

The Zoom plugin's OAuth state-parameter page, in anthropics/knowledge-work-plugins, describes protection against Cross-Site Request Forgery (CSRF) as a sequence of five steps:

1. The app generates a random `state` value before redirecting to OAuth.
2. The app stores that value in the user's session.
3. Zoom includes the state in the callback.
4. The app verifies that the returned state matches the one in the session.
5. If the two don't match, the app rejects the request as a detected CSRF attempt.